**Q: As I understand it, the agent generation prompt in plugin-dev doesn't hand back a finished agent file, and I still have a conversion step. Correct?**

Correct. The AI-assisted generation prompt in the plugin-dev agent-development skill, which drafts agents for Claude Code plugins, asks the model to return JSON with three fields: `identifier`, `whenToUse` and `systemPrompt`.

```
{
  "identifier": "agent-name",
  "whenToUse": "Use this agent when... Typical triggers include [...]. See \"When to invoke\" in the agent body.",
  "systemPrompt": "You are..."
}
```

You then convert that JSON into the agent file format, which is a Markdown file with YAML frontmatter at the top and the system prompt as its body. The skill keeps the complete template for this method in `examples/agent-creation-prompt.md`.